# Execution trace: two consecutive polling runs

This trace follows a poller that reads Security posture activities from the Claude Compliance API Activity Feed every 5 minutes, an example interval; choose whatever your alerts need. Letters stand for activity `id` values. Each run sends this query to `GET /v1/compliance/activities`:

```text
activity_types[]=org_security_control_attestation_updated
& created_at.gte={now - 4 hours}
& order=asc
& limit=5000
```

**Run 1, 14:00 UTC.** The poller fixes `created_at.gte` at 10:00, in UTC and URL-encoded, before its first request. The response holds A (created 11:10) and C (created 13:40). Neither is among the stored IDs, so both are stored and their IDs are added. Because `has_more` is false, the run ends.

Had `has_more` been true, the poller would have repeated the request with `after_id` set to the page's `last_id`. The filters, the 10:00 bound and `order` would stay unchanged. With `order=asc`, that request returns the next page of newer activities.

**Between runs.** Activity B becomes queryable at 14:03, although its `created_at` is 13:20. The feed's usual indexing lag is 1 minute, but any Security posture activity can arrive later than that.

**Run 2, 14:05 UTC.** The cursor starts as null again and the lower bound becomes 10:05. The response is A, B, C. The poller recognizes A and C by `id`, skips them, and stores B.

Two alternatives fail on this data. A poller that resumed from C's cursor, or from a `created_at.gte` of 13:40, would never see B, since B sorts before C. A poller that re-read the 4-hour window without checking `id` would store A and C twice. Consecutive windows overlap, which makes deduplication on `id` required.